**What steps does create-cowork-plugin go through?**

Anthropic's create-cowork-plugin skill, which builds a Claude Cowork plugin through guided conversation, runs in five phases:

1. **Discovery** is about understanding what the user wants to build.
2. **Component Planning** determines which component types are needed.
3. **Design & Clarifying Questions** specifies each component in detail.
4. **Implementation** creates all the plugin files.
5. **Review & Package** delivers the `.plugin` file.

File creation is therefore the fourth phase, after the goal, the component types and the detailed design have been worked out, and the ready-to-install `.plugin` file arrives in the last phase.